Translators at a subtitling studio sometimes ask for more Claude allowance before a big delivery. The developer automating the replies plans two steps, first writing the new ceiling and then somehow marking the ask as handled.

One call covers both in the Spend Limits API for Claude Enterprise organizations. When a member has a pending increase request, `POST /v1/organizations/spend_limit_increase_requests/{id}/approve` resolves it and writes the per-user override (that member's own cap). `POST /v1/organizations/spend_limits` is the wrong choice here, since it sets the cap and leaves the request pending. In the Python SDK:

```python
client = anthropic.Anthropic()

increase_request = client.beta.organization.spend_limits.increase_requests.approve(
    "slir_01AbCdEfGhIjKlMnOpQrSt", amount="75000", suppress_notification=True
)
```

The `amount` is the new cap as a string in minor units, such as cents. `suppress_notification` is for studios whose own system tells the requester. The Enterprise Admin API key needs the `write:spend_limits` scope.